The Polly plugin for Claude does more than launch polls and surveys, per its marketplace listing. Once a team has answered, Polly can retrieve responses and results, summarize the feedback and identify themes, and turn team responses into clear insights and next steps. It also assists with preparation, helping to draft questions, activities and engagement formats.